A genealogy service budgeted for a bill one tenth the size after moving its archive-reading agent in Claude Managed Agents from Claude Haiku 4.5 to Claude Haiku 5.5. The bill fell less, and a few sessions that load entire parish registers explain why: Claude Haiku 5.5 prompts over 100,000 tokens pay higher long context prices.

Anthropic's October 7, 2026 run of 79 Managed Agents tasks showed the same gap. Token prices fell by up to 90% between the two models, while the token cost of the tasks fell about 75%. About 5% of Claude Haiku 5.5's requests had prompts over 100,000 tokens, and they carried 73% of its cost. Those costs were list prices with 5-minute prompt caching and excluded session runtime. A sounder forecast counts the requests above 100,000 tokens, prices each for its own prompt length, and compares models on cost per completed task.